To see how a rough draft becomes a polished, finished document while the writer stays in Word, a learner can watch a 7-minute video on Claude Academy. Its subject is Claude for Word, the product in which Claude works with a person directly in their document. The tutorial's title is "Claude for Word: Turn a draft into a finished document with Claude".